A team using Anthropic's On-Call Kit (anthropics/oncall-kit) can swap Datadog for Grafana, or PagerDuty for Opsgenie, without changing any skill. This works because skills, the markdown files that instruct Claude on jobs such as triaging an alert, mention only capabilities: the log store, the pager, the code host and so on. Vendor names appear in exactly one place in the kit, the file that maps each capability to the tool the channel has connected. That file is `STACK.md`.